Users who don't have the AWS CLI can still authenticate to Amazon Bedrock from Claude Desktop on 3P (third-party inference) by signing in to AWS inside the app. The administrator sets four SSO values together for this. Three of them are the SSO role name, the SSO account ID and the SSO region. The fourth, which enables in-app AWS sign-in, is the AWS SSO start URL, stored in the string key `inferenceBedrockSsoStartUrl` (since version 1.6259.0).